The server SDK described in the non-normative guidelines of SEP-2640, the Model Context Protocol (MCP) Skills Extension created 2026-04-23, takes on several jobs once a skill directory is registered. It reads the `SKILL.md` frontmatter to populate resource metadata and serves file content on `resources/read`. It answers `skills/get`, and it answers `skills/list` where the server's skill set is bounded. It also computes each entry's digests and sizes from the registered files, and it warns when a registered skill exceeds the extension's limits.